**Worked example: a database administrator and the email server**

Anthropic's guide on Zero Trust for AI agents observes that a database administrator doesn't need access to the email server. This example applies the guide's ideas to that case. Suppose a team finds that the administrator's account can reach the email server, and it weighs two fixes: rate-limiting the account's requests to that server, or removing the access entirely.

**Step 1: apply least privilege.** This Zero Trust principle grants only the minimum access necessary for a specific task. Email server access falls outside what the administrator needs. Constraining what each identity can access contains the blast radius, or reach, of any single compromise.

**Step 2: assume breach.** Zero Trust designs expect that compromise will occur and aim to limit the damage an attacker can cause. One requirement of this principle is that compromising one system doesn't grant access to others, so the team considers what an attacker holding this account could reach.

**Step 3: run the design test.** The guide's "impossible, not tedious" test, which informs each of its tier recommendations, asks whether a control makes the attack impossible or just tedious. A rate limit leaves the access in place and adds only friction. Removing the access takes away the account's ability to reach the server.

**Step 4: settle any doubt.** When in doubt, the guide advises preferring a control that removes a capability over one that throttles it. The team removes the account's access to the email server.